**Selecting text, opening links and adding notes from the keyboard in Claude Code**

To attach a note to a permission prompt in Claude Code's screen reader mode, the user picks an option first and presses Tab afterward. To select text in fullscreen mode, the prompt must be empty, and `Shift+Left` brings up a selection cursor. A link sitting beneath that cursor opens with `Ctrl+]`. All three controls arrived in Claude Code 2.1.348.